Token usage from some Claude Managed Agents sessions isn't tied to any of an organization's API keys in the beta Usage and Cost Analytics API. Those rows have `api_key_id` set to `null`, and the usage is credited to a service account that Anthropic manages. Matching actors against the organization's own list of created service accounts leaves this one unmatched, since it is absent from that list. Its ID takes the form `svac_...`.